**Keeping a support bot running through staff changes**

A support bot that calls the Claude API may run for longer than any one developer stays with the company. If the bot sends a developer's personal API key, it breaks when that developer is removed from the organization. To avoid tying the bot to one person's membership, authenticate it with a key that belongs to a non-human identity. This is a service account key: it survives the removal of whoever created it and works for as long as its service account isn't archived.